**Agent Battle**

"Agent Battle" is a Code with Claude workshop in `agent-battle/` of Anthropic's GitHub repository `anthropics/cwc-workshops`. It is a 45-minute competition in which participants configure a Claude Managed Agent by choosing its system prompt, skills, MCP (Model Context Protocol) servers and model. The configured agent drives a local game bot over MCP. Most diamonds wins, and fewest tokens breaks ties.